**The "pauses" outcome of `auto` in Claude Managed Agents**

"Pauses" is the outcome of the Claude Managed Agents `auto` permission policy that occurs when the server evaluated a tool call and reached no determination. The session pauses exactly as it does under `always_ask`, the policy that waits for approval of each call. Your client responds with a `user.tool_confirmation` event whose `tool_use_id` is the triggering event's ID:

```json
{ "type": "user.tool_confirmation", "tool_use_id": "sevt_abc123", "result": "allow" }
```